The `clearance` skill in Anthropic's `ip-legal` plugin (anthropics/claude-for-legal repository) treats a practice profile that still contains `[PLACEHOLDER]` or `[Your Company Name]` as unconfigured and offers two choices. The user can run the 2-minute setup interview:

```
/ip-legal:cold-start-interview
```

Or the user can say "provisional" to run the trademark triage against generic defaults: US jurisdiction, middle risk appetite, lawyer role, no playbook. Every provisional output is tagged `[PROVISIONAL — configure your profile for tailored output]`.